**Q: Honestly, Claude Code's auto mode keeps blocking totally routine stuff against our own buckets and services, and it pauses constantly. Is it broken, or are we doing something wrong?**

It's probably neither. Auto mode uses a classifier model to review actions, and repeated blocks usually mean that classifier is missing context about your infrastructure. You have two remedies:

* Run `/feedback` to report false positives, meaning blocks on actions that were fine.
* Have an administrator configure trusted infrastructure by adding your repos, buckets, and services to the `autoMode.environment` setting.

By default, the classifier allows sending data to the trusted domains, buckets, and services listed there. That allowance covers data flow only, not destructive or credential operations on the same infrastructure.